**The MCP tunnels show up for me in the Claude Console, but I can't change anything. Would generating an API key let me manage them from code?**

An API key won't help. MCP tunnels are managed with an access token that has `workspace:manage_tunnels`, and that token is obtained through Workload Identity Federation. This sets tunnels apart from workspace resources such as files or Message Batches.

What you see in the Console matches the organization developer role: developers can view tunnels there but can't change them. Managing tunnels in the Claude Console requires the admin organization role. You can ask an organization admin to make the change in the Console, or manage the tunnel programmatically with a `workspace:manage_tunnels` token.